**Q: Can `builtinToolPolicy` name tools like `LSP` or `CronCreate`? One of our machines logs a configuration error for them.**

It depends on the Claude Desktop version on that machine. In v3.1623.0 (2026-10-20), the managed configuration key `builtinToolPolicy` began accepting every built-in tool name that the release's Claude Code publishes, `CronCreate` and `LSP` among them.

An earlier release dropped each name it did not know and reported a configuration error, which matches what you see, so check whether that machine runs a version before v3.1623.0. There was a second effect on those releases: if dropping unknown names left no name at all, the app asked before each tool it knew. A policy made up only of newly accepted names therefore produced prompts on older installs.